"We already know how to make certificates, so can we make these too?" The question came from an operations engineer at a bicycle-sharing company who was linking Claude to the in-house tool that tracks dock repairs.

For MCP tunnels in Claude Enterprise, the answer is the approach called your own certificates. The team creates the certificate authority (CA) itself. Creating the server certificate for the tunnel stack's proxy is optional, which gives two variants. With your own CA, the stack's setup component still issues and renews the server certificate. With your own server certificate, the team issues and renews that certificate as well.

In both variants, an Owner (Owner or Primary Owner) adds the CA in claude.ai. For a new install, the engineer follows the Helm or the Docker Compose setup page from its start.